# How to archive a certificate on a tunnel with curl

The Tunnels API is a research-preview part of the Claude API, and every call to it needs the `mcp-tunnels-2026-06-22` beta header. These steps use its Archive Tunnel Certificate endpoint to make Anthropic stop trusting one certificate for one tunnel.

**1. Collect two IDs.** Both are strings and both go in the URL path. The tunnel's ID, `tunnel_id`, has the form `tnl_...`. The ID of the certificate you are archiving, `certificate_id`, has the form `tcrt_...`. Put them in the shell variables `TUNNEL_ID` and `CERTIFICATE_ID`.

**2. Send a POST with an empty body.**

```bash
curl https://api.anthropic.com/v1/tunnels/$TUNNEL_ID/certificates/$CERTIFICATE_ID/archive \
    -X POST \
    -H 'Content-Length: 0' \
    -H 'anthropic-version: 2026-10-21' \
    -H 'anthropic-beta: mcp-tunnels-2026-06-22' \
    -H "Authorization: Bearer $ANTHROPIC_API_KEY"
```

**3. Read the response.** A 200 status comes with a JSON object of this shape (the values are placeholders):

```json
{
  "id": "id",
  "archived_at": "2019-12-27T18:11:19.117Z",
  "created_at": "2019-12-27T18:11:19.117Z",
  "expires_at": "2019-12-27T18:11:19.117Z",
  "fingerprint": "fingerprint",
  "tunnel_id": "tunnel_id",
  "type": "tunnel_certificate"
}
```

The fields `archived_at`, `created_at` and `expires_at` hold timestamps, and `type` is `"tunnel_certificate"`.

**4. Know what changed.** The certificate has left the set that Anthropic trusts for this tunnel. Its record is kept, so archiving withdraws trust without deleting anything. If it was the tunnel's last non-archived certificate, the tunnel rejects MCP (Model Context Protocol) traffic until a new certificate is added.